# Glossary: terms for prompt cache invalidation on Claude Platform

**Prefix match.** The rule Claude's prompt cache uses to decide what it can reuse. The comparison is byte-exact and follows request order: tools, then the system prompt, then messages. A change at any position invalidates whatever comes later, so an edited tool definition also affects the system prompt and messages behind it.

**Cache write.** What the invalidated part of a prefix is billed as. Writing to the 5-minute cache costs 1.25x the input price.

**Cache read.** What an intact prefix is billed as. The price is a small fraction of the input price, and the fraction differs by model.

**Write-to-read ratio.** How much more a 5-minute rewrite costs than a read, at list prices:

| Models | Read price | A rewrite costs |
| --- | --- | --- |
| Claude Haiku 5.5 | 0.1x input | 12.5 reads |
| Claude Opus 5.5, Claude Sonnet 5.5 | 0.05x input | 25 reads |
| Claude Fable 5.1, Claude Fable 5.2, Claude Mythos 5.1, Claude Mythos 5.2 | 0.025x input | 50 reads |

**Prefix check.** A check that some Claude models run. On those models, editing the system prompt or `tools` in an ongoing conversation can produce a 400 error, so such changes go in `messages` where the platform supports it. A natural break is no exemption: Anthropic found that Claude Opus 5.5 and Claude Fable 5.2 rejected such edits, sent with earlier thinking blocks, even on the first request after a token-threshold compaction.

**Cache diagnostics.** The feature that shows where a request's prefix diverged from the cached one. After any cache-invalidating change, check whether cache reads have dropped, and use it if they have.